Sofia's commands keep getting refused in Claude Code with no safety verdict attached. She's in auto mode, where a classifier checks actions such as shell commands before they run, and her company routes traffic through an LLM gateway. A teammate says the gateway can't be the problem, since she never saw the "this session isn't eligible" notice.

The teammate's reasoning doesn't hold. When a gateway cuts responses short or rewrites the check results into a form Claude Code can't read, the user gets denials with no verdict in place of that notice.

Sofia should ask the gateway's admin to look at the response side. Claude Code expects the gateway to return responses and streaming events without dropping fields or rewriting tool-use IDs, and to keep the `safeguard_results` field, which carries the checks' results.